A contract attorney starts setup from inside a client's project folder, but the documents she wants read sit in Downloads and Dropbox.

The `cold-start-interview` skill in the `regulatory-legal` plugin (anthropics/claude-for-legal) includes an install scope check for this case. If Claude notices that the working directory is inside a project rather than the user's home directory, it warns once, before the orientation, that the plugin may be project-scoped. A project-scoped plugin can only read files in the current directory.

Claude then asks her to confirm one of two paths before proceeding. She can continue with project scope and move her files into that folder, or she can pause and reinstall the plugin user-scoped, as QUICKSTART.md describes, so that it can read documents from elsewhere. Had she started from her home directory, the check would have been skipped silently.